At startup, a knitting-pattern helper on App Engine reads its Google identity token once, stores it in a global variable and hands that same string back whenever asked. A reviewer flags the shortcut: the Python process stays up for days.

The concern is valid, because Google identity tokens expire after roughly 1 hour. With Workload Identity Federation (WIF), which exchanges the Google token for a short-lived Claude API access token, the Anthropic Python SDK takes a token provider through `identity_token_provider`. Before expiry the SDK calls that provider again and repeats the exchange automatically, so the function should fetch a fresh token from the metadata server on each call:

```python
import google.auth.transport.requests
import google.oauth2.id_token

AUDIENCE = "https://api.anthropic.com"

def fetch_google_identity_token() -> str:
    request = google.auth.transport.requests.Request()
    return google.oauth2.id_token.fetch_id_token(request, AUDIENCE)
```

The developer deletes the global and passes this function itself, `identity_token_provider=fetch_google_identity_token`.